**`workspace_id` versus `workspace_uuid` in a leaf**

`workspace_id` and `workspace_uuid` can both appear on an Access Transparency event served by the Activity Feed of the Claude Compliance API, but only `workspace_id` enters the leaf, the event's entry in the beta transparency log. Each leaf version defines a fixed set of fields, and anything served outside that set is ignored during a rebuild. `workspace_uuid` is outside it. So is `transparency_log_leaf_index`, the integer pointing to the event's position in the log.